**Anatomy of one result line**

An eval hill-climbing loop (`/claude-api hillclimb`) reruns a Claude-powered app against fixed test cases after each change. In the default layout, each run of a case (a "rep") becomes one JSON object in `results.jsonl`. A fully populated one, spread over several lines here for reading:

```json
{ "prompt_id": "case_17", "rep": 0, "prompt": "...full prompt text...",
  "tags": ["topic-a", "hard"],
  "grade": {"pass": 1, "quality": 7.2, "verbosity": 3.0},
  "explanation": {"quality": "Cites two sources; balanced."},
  "model": "claude-opus-5-6",
  "latency_s": 12.4,
  "tool_calls": 2, "web_searches": 1,
  "usage": {"input_tokens": 1200, "output_tokens": 480} }
```

**`prompt`** carries the whole prompt, not an excerpt, because the report puts it on screen.

**`tags`** is a sequence in which position counts. The first entry, `tags[0]`, is the primary grouping key, so this case is grouped under `topic-a` rather than `hard`.

**`grade`** maps metric ids to numbers when the eval has several metrics. A lone bool or a lone number is valid too.

**`explanation`** is optional and meant for judge-kind metrics. It uses the same metric ids as `grade`, so the reasoning above belongs to the 7.2 on `quality`.

Two further keys are absent from the example and may be added:

- **`attachments`** lists objects shaped `{kind: "image"|"file"|"url", ref, alt?}`, which are shown alongside the prompt. The full viewer renders them; the lite report does not, so keep each file `ref` relative to the flow's root directory, where a reviewer can open it directly.
- **`meta`** is a dict with any contents you like, surfaced in the transcript header.